A first-year associate building a chart against an earlier patent wants to mark one element as "close enough" and wonders which label fits. In the `/claim-chart` skill of Anthropic's litigation-legal plugin, three mapping labels are restricted to one kind of chart. The `doe` label, short for doctrine of equivalents, means the feature is equivalent under function-way-result or insubstantial differences, and it is used only in infringement charts. The labels `anticipation` and `obviousness-combination` are used only in invalidity charts, which map claim elements against prior art. Because his chart runs in the `--invalidity` sub-mode, `doe` is unavailable. He can use the two invalidity labels or those shared by both charts, such as `partial` when some of the element is present.